**Claude's enterprise search only looks at my own files, doesn't it?**

No. When you ask a question using enterprise search, Claude can search across your company's connected data sources in one place, so the answer draws on the organization's collective knowledge and is not limited to your own files. Anthropic gave an example in its October 16, 2025 announcement: ask Claude about the company's policy on remote work, and it can return one detailed report with information from HR documents in SharePoint, email discussions in Outlook and team guidelines from various sources.